Streamlined quality assurance (QA) and round-the-clock help for product partners are the two purposes behind an AI assistant in use at a large Korean ecommerce company. Partners can reach it 24/7, and it supports the QA work that precedes a product launch. The company is Lotte Homeshopping, which Anthropic's case study ranks among Korea's top home shopping operators, and the Claude-powered assistant is named Moni.